`pgbouncer.ini`, or your provider's settings, is where you move PgBouncer from transaction mode to session mode before upgrading self-hosted Claude Managed Agents to 0.20.0. Set `pool_mode` to `session` there, and do the same in any override for your database or user. If you run PgBouncer yourself, follow the edit by stopping it with its `SHUTDOWN` command and starting it again, which reconnects the servers.